**New to Claude here. Where do I actually go to see which apps I can hook up?**

The place to look is the Connectors Directory, Claude's catalog of connectors (MCP servers that link Claude to apps and services). There are two ways in, depending on who you're browsing for:

- For your own account, open claude.ai/customize/connectors.
- If you're an Owner on a Team or Enterprise plan, go to **Organization settings > Connectors**, at claude.ai/admin-settings/connectors.

The first address is the personal view, and the second is the organization-level view for Team and Enterprise Owners.